**Q: I have a pile of Claude API agent transcripts and want to see which prompt rules are obeyed. What exactly should I search for?**

Search for the visible trace that each rule demands. Useful ones to count are plan-file writes, forced reasoning blocks, capped or repeated reads, per-edit suite runs (running the test suite after each edit) and narration phrases. Pair each scaffold instruction with its trace: a rule to keep a plan file maps to plan-file writes, and a rule to announce each step maps to the narration phrase. One correction is required before trusting the totals. The prompt usually contains the marker too, so subtract its own occurrences. A near-zero count after that means the model is ignoring the instruction.